**What is Claude Ship?**

*Someone in our standup said we should look at "Claude Ship" because our pull requests sit around for days. Is it a deployment tool? One bot, or several?*

Claude Ship is several agents grouped under one name, and their job is to help get your team's GitHub pull requests ready to merge. The set has three members: Code Review, PR Steward, and Claude Approvals. So your colleague's suggestion fits the problem: if the bottleneck is moving GitHub pull requests to a mergeable state, Claude Ship is the set of agents aimed at that stage of the work.